Kofi inherited Slack administration at an events agency. Claude no longer joins new `venue-` channels by itself, but in the older `venue-` channels it still has credentials that nobody attached to those channels directly.

The explanation is in Claude Tag's **Auto-join channels** table, on the **Advanced** tab of the **Slack** page or the workspace's page under **Claude's access > Channels**. Kofi finds a `venue-*` row marked **Not auto-joined**. The label means the auto-join list no longer carries the pattern, but the pattern still has bundles attached. A bundle is an organization-level set of credentials.

Claude joins no new channels for such a row. Its bundles, however, keep attaching in matching channels Claude is already in. To end that, remove the bundles from the row, an edit that needs an Owner of the Claude organization.